Pausing an agent over HTTP with single sign-on requires having the token in hand. On a self-hosted Claude Managed Agents server, the terminal login command can supply it. Point the command at the server through its `https://` address, or through a port forward to `127.0.0.1`. The command prints the token when you include the flag `-print-env`. For a pause, the token must belong to an administrator or to the creator of the agent.